# Import reference: packages behind files and raw responses in the Anthropic Java SDK

An unresolved symbol in the editor often means a missing import. These are the homes of the types that the Anthropic Java SDK uses for uploads, downloads and raw responses.

**`com.anthropic.core`**
- `MultipartField` wraps a file for any SDK method that accepts one. Start with `MultipartField.<InputStream>builder()`, supply `.value(...)`, `.filename(...)` and `.contentType(...)`, and call `.build()`.

**`com.anthropic.models.files`**
- `FileUploadParams` describes an upload. Its builder's `.file(...)` method receives the finished `MultipartField`.
- `FileMetadata` is the return type of `client.files().upload(params)`.

**`com.anthropic.core.http`**
- `HttpResponse` represents a binary response, meaning one that isn't necessarily parsed as JSON. A download by file ID returns it.
- `HttpResponseFor` is the raw response type. Placing `withRawResponse()` before `create` gives an `HttpResponseFor<Message>`, and its `requestId()` returns `Optional<String>`.

```java
import com.anthropic.core.http.HttpResponse;
import com.anthropic.core.http.HttpResponseFor;
import com.anthropic.models.files.FileMetadata;
import com.anthropic.models.messages.Message;

FileMetadata metadata = client.files().upload(uploadParams);
HttpResponse binary = client.files().download("file_abc123");
HttpResponseFor<Message> raw = client.messages().withRawResponse().create(messageParams);
```

Above, `client` is an `AnthropicClient`, `uploadParams` is a `FileUploadParams` and `messageParams` is a `MessageCreateParams`. The names `HttpResponse` and `HttpResponseFor` sit next to each other in autocomplete, so check which one a call returns before accepting a suggestion.

Batch processing is found by following the client. Message batches live one level below messages, at `client.messages().batches()`, and the batches there can be listed and paginated through.